**`--certificate-identity-regexp` and the MCP tunnel releases page**

`--certificate-identity-regexp` is the cosign option that states the signing identity expected for a Claude Enterprise MCP tunnel release. Should that identity change, the new value appears on the MCP tunnel releases page. The same page is where to get the chart version and the three digests, each of which starts with `sha256:`. The registry is the wrong place to read them from, because older signed releases pass the signature check too.